The company card that pays for a veterinary clinic's Claude API usage expires this month, and a replacement has arrived. Grace, the office manager, needs to get the new card on file.

The payment method is changed on the Billing page of the Claude Console, and the change requires an Admin or Billing role. If Grace holds neither role, a colleague who does has to make it. The steps are:

1. Log in to the Claude Console with an Admin or Billing role.
2. Go to the Billing page at platform.claude.com/spending/billing.
3. Click the pencil icon next to the current payment method.
4. Enter the new card details in the "Update payment method" modal, the dialog that opens, and click "Update."